A hobbyist finishes deploying her agent runner to Cloudflare and starts a test session, but nothing runs. Every piece of queued work is stopped and refused, and she suspects a broken deploy.

The Cloudflare Containers demo in anthropics/claude-quickstarts behaves this way on purpose: it fails closed. The demo passes the environment key into every container, where the agent can read it and use it to claim any session's work. So the Worker force-stops and refuses every work item until this is set in `wrangler.toml`:

```toml
ALLOW_ENVIRONMENT_KEY_IN_SANDBOX = "true"
```

The sibling sandbox providers in the repository use the same switch for their fallback. She should turn it on only if every session in the environment trusts every other. Once it is on, the Worker logs a warning each time it starts a container.